**Worked Example: Matching a Learner's Goals to the AI Fluency Course**

Priya, an editor, is starting "AI Fluency: Framework & Foundations" on Claude Academy. The first lesson asks what she hopes to gain, so she writes down four goals and compares each with the outcomes the course promises.

*"I want a consistent approach."* This matches the first outcome, a framework for thoughtful AI interaction.

*"I want to know which jobs to bring to AI."* The course aims to give learners confidence in choosing when and how to work with AI effectively.

*"I want to get better at the hands-on work."* Practical collaboration skills are the third outcome.

*"I want to stand behind what I publish."* The fourth outcome is the ability to evaluate and disseminate AI-assisted work responsibly.

Next she looks at what the course covers. It works through each of four core competencies called the 4Ds, namely Delegation, Description, Discernment, and Diligence, and it adds key technical and practical concepts. The upcoming lesson will also name three key ways people collaborate with AI: Automation, Augmentation, and Agency.

One of the lesson's takeaways makes her revise her list. Her goals had been mostly about skills, yet the course states that effective AI collaboration takes two things: practical skills and a fundamental shift in how people think about working with AI. She adds a fifth line, which reads, "I want to rethink how I approach working with AI."